A ticketing company runs a customer chat that spikes whenever a big concert goes on sale. Its organization has a capacity commitment with Anthropic for Claude Opus 4.8, and the developer expects that arrangement to follow along when the model ID changes to `claude-opus-5-6`.

The commitment is a Priority Tier commitment, and Claude Opus 5.6 doesn't support Priority Tier. This is one of the changes that can affect an application even when every request succeeds, so clean test runs don't settle the question.

An organization with a Priority Tier commitment needs to plan capacity for Claude Opus 5.6 separately. That applies to migrations from Claude Opus 4.8, 4.7, 4.6, 4.5 and 4.1. The ticketing company should work out how it will cover on-sale peaks on Claude Opus 5.6 before it moves the chat over.